**Pinning a Claude API federation rule to your tenant**

To limit a federation rule to your own tenant, its `match` conditions can check an identity-bearing claim, use a subject prefix that pins the tenant (in the form `repo:YOUR_ORG/...`), or use a CEL expression that refers to such an identity claim, `claims.repository_owner` being one. The Claude API makes one of these mandatory whenever the rule's issuer is a well-known shared issuer. That group consists of GitHub Actions, GitLab, Buildkite, Terraform Cloud and Google.